**`Annotated` and `Field` for MCP tool inputs**

`Annotated`, from Python's `typing` module, and `Field`, from the Pydantic library, together attach a description to a tool input in the MCP Python SDK. The input's type is wrapped in `Annotated`, and a `Field` with a `description` is added beside it. The type of `hour` below stays `int`, and Claude sees the description next to that type in the tool definition.

```python
from typing import Annotated
from pydantic import Field

@mcp.tool()
async def find_available_rooms(
    day: date,
    hour: Annotated[
        int, Field(description="Start hour on a 24-hour clock (2 p.m. is 14).")
    ],
    people: int = 1,
) -> dict[str, Any]:
    ...
```